**Anthropic managed Claude on Google Cloud: the PHP setup**

For the Anthropic managed variant of Claude Models on Google Cloud, a PHP developer supplies a workspace ID to the Anthropic PHP SDK. It can come from the environment through `ANTHROPIC_GOOGLE_CLOUD_WORKSPACE_ID`, or from code through `workspaceId`:

```php
use Anthropic\GoogleCloud\Client;

$client = new Client(workspaceId: $id); // $id: the workspace ID
```

The class involved is `Anthropic\GoogleCloud\Client`, which has beta status and needs `google/auth`. It differs from `Anthropic\Vertex\Client`, which handles the Google managed variant.